**Three plugins, one refused archive: choosing where the fix goes**

An administrator sees three plugins whose content scans ended `errored` with the reason `scan_invalid_archive` in the Claude Platform Plugins API. (Requests that send the `ce-plugins-2026-09-01` beta see hyphens in place of the underscores.) The scan refused or could not process each archive. All three need changed files stored as a new version, and running the scan again does not help.

**Plugin A: organization-owned, `manual` marketplace, very repetitive content.** The administrator changes the files and uploads a version through the API. If the plugin is not pinned to a chosen served version, members can lose it after the upload.

**Plugin B: member-owned, `manual` marketplace.** The API cannot upload to it. Its owner changes the files and stores the new version in claude.ai.

**Plugin C: marketplace synchronized from Git, containing both `Read.md` and `read.md`.** Paths that differ only in letter case, Unicode normalization, or trailing dots and spaces cause this error, so one file must be renamed in the repository. The next synchronization stores the version. Someone who manages the marketplace can start a synchronization in claude.ai, which the API cannot do.

Ownership also limits cases where a new scan of unchanged files is the goal, such as the reason `scan_did_not_finish`. The API offers no rescan request, and reads never trigger one. Uploading the same files as a new version with its own scan works only for a plugin like A. Plugins like B and C depend on a retry in claude.ai, if one is offered, and otherwise on support.